**Q: Our self-hosted Agent Proxy runs in a pod on AWS. Can sessions reach AWS services through the pod's identity, and is there a catch?**

They can. On AWS or Google Cloud, Claude Code's self-hosted Agent Proxy can sign requests or get tokens as the identity of the machine or pod it runs on.

The catch is permissions. When the proxy signs a request with its AWS identity, or adds a token from its Google Cloud identity, that request gets the identity's permissions. If the pod's identity has broad access, the requests signed with it have that access too. Give the identity only the access that your sessions need.